Sofia, a front-end developer, ships a Claude Code plugin with three different autonomous helpers. She wants users to tell them apart on screen, and her first thought is to give one of them her company's orange.

The setting for this is the required `color` field in each agent's YAML frontmatter, which serves as the agent's visual identifier in the UI. The agent-development skill in Anthropic's plugin-dev toolkit (repository anthropics/claude-plugins-official) lists six options: `blue`, `cyan`, `green`, `yellow`, `magenta` and `red`. Orange is not among them.

The skill advises choosing distinct colors for different agents in the same plugin and using consistent colors for similar agent types. Sofia therefore gives her three agents three different values from the list, each set with a line like this:

```yaml
color: blue
```